An AI security server that takes six seconds to judge a prompt is, with default settings, treated as unreachable by Inference hooks (Claude Enterprise), because the whole exchange gets 5,000ms. That budget is **Prompt verdict timeout (ms)**, adjustable from 1 to 10,000ms and best set to the lowest value the server can reliably meet. It sits under the **Check prompts and tool calls** switch, or under **Failure handling** where the switch isn't shown. Since **Test connection** and circuit breaker recovery checks depend on it, it remains editable while that switch is off.